The size check in a marathon-coaching chat app looks at the runner's newest message and nothing else. Yet the actual call also carries weeks of earlier conversation plus the coach's standing instructions, so the developer's figure describes only a slice of what goes to Claude.

The Claude API's token counting takes the planned request's parts together. In TypeScript, hand `client.messages.countTokens` three things: the model ID, the conversation and the system prompt.

```typescript
import Anthropic from "@anthropic-ai/sdk";

const client = new Anthropic();

const countResponse = await client.messages.countTokens({
  model: "claude-opus-5-6",
  messages: messages,
  system: system,
});
```

In this app, `messages` is the full training conversation and `system` is the coaching instructions, the same values that will later go to `client.messages.create`. The count arrives as `countResponse.input_tokens`, available before the real request is sent and ready to be turned into an input cost estimate.